During code review for an esports tournament platform, a teammate points out that the bracket MCP server checks an agent token's signature and header and then lets the request through. A token meant for the prize-payout server would pass too. The tokens are short-lived JWTs that a self-hosted Claude Managed Agents server signs to name each agent, and their claims need checking as well.

Besides a valid signature and header, the bracket server should require all of the following:

* `iss` equals the platform's issuer URL.
* `aud` equals the bracket server's own audience, which shuts out the payout token.
* `token_use` is `agent`.
* `exp` is in the future.
* `iat` is not in the future.
* An access rule allows the `agent_id`.

A request that fails any one of these tests is refused.